The agent naming rules in Anthropic's create-cowork-plugin component schemas (GitHub repository anthropics/knowledge-work-plugins) govern the `name` field of a plugin agent. A name must be 3-50 characters long, contain only lowercase letters, numbers and hyphens, and start and end with an alphanumeric character. Underscores, spaces and special characters are not allowed. The sample agent's name satisfies all of these rules:

```markdown
name: code-reviewer
```